**From extreme inputs to the Browser Use Demo's five edge case groups**

Messages of 100k+ characters count as boundary conditions, while histories of 1000+ messages, nesting of 100+ levels and circular references count as performance edge cases. A tool that is referenced but not in session_state is a state inconsistency. Failures in imports, asyncio, environment variables, lambda evaluation or Base64 decoding fall under error conditions, and type mismatches, such as wrong types for expected fields, complete the list. These five categories organize the edge cases tested by the Browser Use Demo suite in Anthropic's claude-quickstarts repository.